**Usage and Cost Analytics API: how a date range is written**

The Usage and Cost Analytics API (beta) on Claude Platform expects RFC 3339 timestamps that carry a UTC offset, as in `2026-09-01T00:00:00Z`. The instant given in `starting_at` is part of the range, while the instant given in `ending_at` is not. Two tests apply to `starting_at`, and it must pass both: the value has to be January 1, 2026 or later, and it has to fall within the last 456 days.